Model calls from a newspaper's fact-checking agents cross two proxies. The first injects caching hints into each request, a trick from an earlier project. The second inspects requests bound for the Claude API and passes only approved headers and fields. The server is on 0.15.0 and due for an upgrade.

Both proxies can cause failed model calls once self-hosted Claude Managed Agents is upgraded from 0.16.0 or earlier, and each needs its own change. On the first, switch off the behavior that adds `cache_control`. On the second, approve two items: the `anthropic-beta` header and the `thinking.block_binding` field.

Suppose the team that owns the filtering proxy can't approve those two items. The fallback in that case is to turn off earlier thinking. The proxy changes are made while the old release is still running.